**Q: Am I right that Claude for Healthcare splits medical coding into one skill for diagnoses and another for procedures?**

That's correct. The Claude for Healthcare plugin has two coding skills, and both are described as working "the way a professional coder builds the claim."

The icd10-cm skill covers diagnoses: it extracts billable ICD-10-CM diagnosis codes from a clinical note. The procedure-coding skill covers procedures: it assigns CPT and HCPCS Level II procedure codes from clinical documentation.

The code sets divide accordingly, with ICD-10-CM belonging to icd10-cm, and CPT and HCPCS Level II belonging to procedure-coding. Both skills are part of the single `healthcare` plugin in the anthropics/healthcare GitHub repository.